The **Link your partner profile** card in Anthropic's Verification Portal appears to a logged-in end customer who opened your enrollment link for their Claude Platform user profile. It names your platform, the user profile's ID, the customer's organization and the time the invitation expires. **Link profile** accepts, and **Skip for now** continues into the portal without linking. Note that the customer sees your Anthropic organization's name and the profile's ID once they log in.